Halfway through a remote cello lesson, the teacher plugs in a better microphone and wants the call to use it. Her app runs on the Zoom Video SDK for Web, so it needs a settings menu that lists her hardware, marks what is in use, and changes it.

According to the Zoom plugin's Video SDK reference, listing happens on `ZoomVideo` itself: `await ZoomVideo.getDevices()` returns `cameras`, `microphones` and `speakers`. Reading and changing the active devices happens on the media stream from `client.getMediaStream()`.

```javascript
const devices = await ZoomVideo.getDevices();
console.log('Microphones:', devices.microphones);

const stream = client.getMediaStream();
const activeCamera = stream.getActiveCamera();
const activeMic = stream.getActiveMicrophone();
const activeSpeaker = stream.getActiveSpeaker();

await stream.switchMicrophone(deviceId);
```

Cameras and speakers change the same way, with `switchCamera(deviceId)` and `switchSpeaker(deviceId)`.